**Getting a run's outcome after an interrupt**

Following an interrupt, a Claude Managed Agents (beta) agent might not receive its usual turn to read how a workflow run, one execution of its multi-agent program, finished. Send a `user.message`, or read `result` directly. Archived or terminated sessions give no such turn at all. At the budget, or with the primary thread waiting on your client, the turn is only postponed, and with async tools the agent can read the ending while a call waits. The `result` field is on the run's final event, `workflow_run.status_ended`.